Two companies in the Enterprise Frontier Safeguards beta can need very different staffing for Safety Case alerts. One routes them to a queue that a person checks every working day, has days instead of hours to respond, and faces no request for 24/7 coverage. The other must respond to Anthropic's alerts within 48 hours, report back within 7 days and, if it applied in the Verification Portal, have a security contact reachable 24/7 for those alerts. The difference is that the second company confirmed the program requirements when accepting the terms, and the first didn't.